**Cancelling the main thread versus stopping background agents**

Claude Code separated two actions in version 2.1.47 (February 18, 2026) to give users more control over the lifecycle of their agents. Cancelling the main thread with ESC no longer ended the agents working in the background, and they carried on. Stopping every background agent, which had been done with a double press of ESC, moved to its own shortcut, `ctrl+f`.